# Two ways of creating a PDF with reportlab

Anthropic's `pdf` skill, in the anthropics/skills repository, shows two approaches to producing a PDF with the Python library reportlab.

The first draws on a canvas at given coordinates. `canvas` comes from `reportlab.pdfgen` and the page size `letter` from `reportlab.lib.pagesizes`. Text is placed with `drawString`, lines with `line`, and `save()` writes the file. The example expresses vertical positions relative to the page height, as in `height - 100`.

```python
from reportlab.lib.pagesizes import letter
from reportlab.pdfgen import canvas

c = canvas.Canvas("hello.pdf", pagesize=letter)
width, height = letter
c.drawString(100, height - 100, "Hello World!")
c.line(100, height - 140, 400, height - 140)
c.save()
```

The second, used for documents of several pages, relies on `reportlab.platypus`. A `SimpleDocTemplate` defines the document. Content objects (`Paragraph`, `Spacer` and `PageBreak`) are appended to a list called `story`, with styles such as 'Title', 'Normal' and 'Heading1' taken from `getSampleStyleSheet()` in `reportlab.lib.styles`. The call `doc.build(story)` produces the PDF.

One rule binds both approaches. The skill says never to put Unicode subscript or superscript characters, such as ₀₁₂ or ⁰¹², in a ReportLab PDF, because the built-in fonts do not include those glyphs and they come out as solid black boxes.

The remedy depends on the approach. Inside a `Paragraph`, ReportLab's XML markup tags do the job, with `<sub>` for subscripts and `<super>` for superscripts:

```python
from reportlab.platypus import Paragraph
from reportlab.lib.styles import getSampleStyleSheet

styles = getSampleStyleSheet()
chemical = Paragraph("H<sub>2</sub>O", styles['Normal'])
```

For text drawn on a canvas, outside any `Paragraph`, the skill's instruction is to adjust the font size and position by hand.